Dmitri is writing a thin HTTP wrapper so that his game studio's build scripts can look up details of a skill's version. He is defining the function signature and has to decide which request headers to expose and which to make mandatory.

For the Get Skill Version endpoint of the Claude API's beta Skills API, `GET /v1/skills/{skill_id}/versions/{version}`, three headers are listed, and each is optional:

- `anthropic-version`, a string; example requests send `2026-10-21`.
- `anthropic-beta`, an array of `AnthropicBeta` values.
- `anthropic-workspace-id`, a string; the example request for Claude Platform on AWS sends it.

Dmitri can give all three optional arguments, typing the beta header as a list and the other two as strings. One beta value changes how the path is read: with `skills-2025-10-02`, versions are addressed by Unix epoch timestamp.